**Can I file null-product rows under "Other" and move on?**

*Grouping Claude Enterprise Analytics API cost by `product` gives me a few rows with `product: null`. My plan is to save them permanently as "Other" and append whatever arrives next time.*

Appending will double-count. `product: null` marks usage or cost that isn't attributed to a known product, and part of it can be activity from the most recent hours. A later data refresh assigns that recent activity to a product. If you keep the old "Other" row and then add the refreshed rows, the same cost sits in your table twice, once under null and once under its product.

Whenever you request recent days again, replace the rows you stored for those days with the new response instead of merging them.